Mei is deep in a new feature for a fitness app when a colleague leaves a comment on yesterday's pull request (PR) about a missed edge case. Fixing it by hand means stashing her work and switching branches for a three-line change.

If her repo runs the claude-code-action, she can tag `@claude` on that review comment. Claude addresses the comment and pushes the fix. Either the reviewer or the author can do the tagging, and the PR thread records both the request and the change.

This fix loop runs through the claude-code-action, so the setup matters. In the managed Code Review service, the comment to know is `@claude review`, and it does something different: it requests a fresh review instead of a fix. Mei should check which of the two integrations her repo has installed before she expects a pushed commit.